**Scoping a project here. If we adopt Claude's SDK browser and computer toolsets, which pieces do we have to provide ourselves?**

Budget for four: the browser, the desktop, the driver (the code that operates the browser or desktop), and the URL policy that vets `navigate` calls. The beta toolsets in the Python and TypeScript SDKs ship with none of these.

What the SDK does is run the checks you configure, pass approved calls to your driver, and build the `tool_result` from what comes back. For the driver, you can start from a provider's partner integration, or write your own with a browser automation library such as Playwright. The example browser driver in the claude-quickstarts repository isn't production code.